A math tutoring app shows students a running digest of the model's reasoning while it works through a problem. After the move from Claude Sonnet 5.5 to Claude Sonnet 5.6, that panel stays blank for a while, and on long problems the client sometimes times out.

The app requests thinking summaries with `display: "summarized"`, and the two models deliver them at different moments. Claude Sonnet 5.5 streams each summary while the reasoning is underway. Claude Sonnet 5.6 holds each summary until the reasoning has ended and returns it then. The remainder of the response streams as before.

The fix belongs in the streaming client. It needs to show students some sign of progress during the reasoning period on Claude Sonnet 5.6, and it needs to be updated so that the wait doesn't trigger a timeout.